Saying "Hello" to `claude-opus-5-6` from a terminal takes one line and no hand-written JSON body. You need a model ID, a maximum token count such as 1024, and a message with a `role` and `content`. The Anthropic CLI (`ant`) takes these three as flags on the `create` action of its `messages` resource:

```sh
ant messages create --model claude-opus-5-6 --max-tokens 1024 --message '{role: user, content: "Hello"}'
```

No `beta:` prefix appears in this command, unlike `ant` commands for agents or sessions.